A language-tutoring app on Claude Haiku 5.5 checks the size of each lesson transcript before deciding whether to start a fresh session. One day the number drops, although no message was removed from the request.

Preserved thinking explains it. On Claude Haiku 5.5, each `thinking` block's `signature` records the `system` prompt, the `tools` and the messages that preceded it, and the API checks replayed blocks against that record. `/v1/messages/count_tokens` applies the same conversation check as `/v1/messages`. With `thinking.block_binding.prefix_mismatch_behavior` set to `"drop_block"`, it returns 200 and omits the dropped block from the count. With `"error"`, it returns the same 400 that the Messages endpoint would, plus the `anthropic-thinking-prefix-mismatch` diagnosis header when that is present. That header is unpublished and may change or stop without notice. The tutor's smaller count can therefore mean that an earlier turn was edited and a thinking block was left out.